One question picks the method for making a Claude-powered app cheaper: is there an eval that measures quality? If not, the app follows a no-eval cost checklist. If there is, and the main aim is to spend less while quality stays equal or improves, the method is an eval-driven cost-reduction search. Teams commonly face this choice while migrating from an older model and prompt to a current one.